**Q: Connected Microsoft 365 under Connectors on claude.ai. Nothing in Claude Code. Why?**

Check how Claude Code is authenticated. A connector that you set up on claude.ai carries over to Claude Code automatically only when the active authentication method there is a claude.ai subscription login. The error Claude Code prints for Anthropic-hosted MCP servers makes the same point: connecting through Settings → Connectors on claude.ai requires `claude auth login`. Two other things are worth confirming. The claude.ai account where you connected the service should be the account you use in Claude Code, and any MCP entry of your own at the same URL, such as one for `microsoft365.mcp.claude.com`, should be removed with `claude mcp remove <name>` so that it can't hide the connector.